Some needs of a Zoom Contact Center project are handled by neighbouring skills in the Zoom plugin for Claude. Cobrowse on web voice/chat channels belongs to `cobrowse-sdk`, and Contact Center REST workflows belong to `rest-api`. Authentication and in-client app identity are shared between `oauth` and `zoom-apps-sdk`. The skill that lists these four as its chaining partners is `build-zoom-contact-center-app`, in the anthropics/knowledge-work-plugins repository.